# How to configure subagents, workflows and the advisor in Terraform

These steps use the Anthropic Terraform provider and the `multiagent` argument of `anthropic_beta_agent`, the Claude Managed Agents resource for an agent. The resource calls a beta API.

1. **Open the typed object.** Write `multiagent = { multiagent_20261001 = { ... } }`. The dated type name is the object's only key. An agent with this type can give work to subagents, launch workflow runs and consult an advisor model.
2. **Place the settings.** The three settings are `subagents`, `workflows` and `advisor`, and all of them sit within `multiagent_20261001`.
3. **List delegation targets.** Put the agents that this agent can delegate to in `subagents.enabled.predefined_agents`.
4. **List workflow agents.** Put the agents available to a workflow in `workflows.enabled.predefined_agents`, which is written the same way.
5. **Disable what you don't want.** Write `disabled = {}` inside the setting.

The following argument allows delegation to an agent named `researcher` and to copies of the agent itself, lets workflows use the researcher, and turns the advisor off:

```hcl
multiagent = {
  multiagent_20261001 = {
    subagents = { enabled = { predefined_agents = [
      { agent = { id = anthropic_beta_agent.researcher.id, version = anthropic_beta_agent.researcher.version } },
      { self = {} }
    ] } }
    workflows = { enabled = { predefined_agents = [
      { agent = { id = anthropic_beta_agent.researcher.id, version = anthropic_beta_agent.researcher.version } }
    ] } }
    advisor = { disabled = {} }
  }
}
```

To stop workflows later, change that setting to `workflows = { disabled = {} }`. Erasing it from the file has no such effect, because an agent holds on to the value it already has for any of the three settings that you remove.